A bike-share operator's on-call engineer has wrapped a cost-reporting job in a retry loop, because its requests for Claude spend per project sometimes come back as `400`. The job runs the `ant` CLI, and nobody remembers when it was last updated.

The job uses reports by project and project tag in the Usage and Cost Analytics API on Claude Platform. These reports are in beta, under the beta header `analytics-usage-cost-2026-08-24`.

The first troubleshooting step comes before any study of the error itself: confirm that the `ant` CLI is the latest version. The same step applies to code that calls the API through an SDK, and to reports that succeed but contain rows that look wrong. With the current version in place, the engineer can go through the specific `400` causes, such as a broken grouping limit or a tag key that the organization never created.